**My environment runs Node 18. Will the web-artifacts-builder project work there, or will I have to sort out Vite versions myself?**

Node 18 is supported. The project created by `scripts/init-artifact.sh`, the initialization script of the web-artifacts-builder skill in Anthropic's anthropics/skills repository, has Node 18+ compatibility. The script achieves this by auto-detecting and pinning the Vite version, so choosing the version is part of the setup it performs. Vite is the tool through which the script sets up the React and TypeScript project that becomes the claude.ai artifact. The stated compatibility begins at Node 18, and the skill makes no claim about earlier releases.